**`system` and `tools` on an SDK message thread helper**

`system` and `tools` become locked on the SDK message thread helper as soon as its thread has a response; a turn that alters either one is refused by the helper. Message threads are a beta Claude Messages API feature, and these two fields belong only on a thread's create request. New values need a new thread, made either from the helper's `params` or by calling `fork` and applying `update` before the fork's first turn. Each route sends the full conversation in a create request, which on models such as Claude Opus 5.6 invalidates earlier thinking blocks and can return a 400.